**`--allow-real-servers` and `--mocks off`**

`--allow-real-servers` and `--mocks off` make `claude plugin eval` (Claude Code v2.1.269 or later) use a plugin's real MCP servers. The first starts the real process for every server you haven't mocked, while mocked tools keep answering from their files. The second disregards `mocks/` completely and starts each server the plugin declares. With either flag, the processes run as you, outside the run's sandbox, and their tools require an `--allow-tools` grant.

```bash
claude plugin eval . --allow-real-servers
```